A head of inside sales wants a concrete figure for how much time AI might cut from simple price quotes before proposing a trial. World Wide Technology (WWT) reported one in Anthropic's case study. WWT's sales operations team built Claude automations that work across supplier platforms and WWT's own systems, starting with routine quotes. In an early pilot on a few programs, the automations prepared 300 to 400 quotes a month. A quote that once took an advisor 20 to 30 minutes to assemble was ready for that advisor's review in about 5 minutes, a result the case study headlines as 75% faster. The advisor still reviews each quote, and the figures come from the pilot rather than all WWT quoting.